Vault create and update requests, and the same operations on vault credentials, can fail with 403 when sent from a `limited` cloud sandbox in Claude Managed Agents (beta, header `managed-agents-2026-04-01`). The message starts `Requests sent from a sandbox with restricted network access are not allowed to use this endpoint.` A vault credential request rejected for what it sets in `auth` (`Auth` in C# and Go) also gets 403, but its message starts `Requests sent from a sandbox with restricted network access are not allowed to set`. Both calls should move out of the sandbox.